Every Friday, the developer of a film-festival scheduling agent writes a summary with one total for tokens trimmed, plus one line for old reasoning removed and one for old lookups removed.

With context editing on the Claude API (beta header `context-management-2025-06-27`), the response's `context_management.applied_edits` array supplies all three. The total can add up `cleared_input_tokens`, which both kinds of entry carry. The item counts have different names: thinking block clearing (`clear_thinking_20251015`) gives `cleared_thinking_turns`, while tool result clearing (`clear_tool_uses_20250919`) gives `cleared_tool_uses`. Reading `type` first tells the code which counter to expect.

```json
"applied_edits": [
  {
    "type": "clear_thinking_20251015",
    "cleared_thinking_turns": 3,
    "cleared_input_tokens": 15000
  },
  {
    "type": "clear_tool_uses_20250919",
    "cleared_tool_uses": 8,
    "cleared_input_tokens": 50000
  }
]
```

This sample request lost 3 thinking turns (15,000 tokens) and 8 tool uses (50,000 tokens).